Every Friday, Declan reviews the open opportunities at his small event-catering company and finds that the records lag behind reality. A wedding booking has moved forward without being marked, and a promised call-back was never written down. He wants help seeing where each sale stands and keeping the entries fresh.

The Zoho Bigin connector for Claude, found in the Claude marketplace under the name Bigin by Zoho CRM, lists three abilities that bear on his problem. It can help with tracking deal stages and sales activities, a deal stage being the point that a sale has reached. Managing tasks, notes and follow-ups is on the list too, which covers the forgotten call-back. The listing also includes "Updating sales records and keeping pipeline data current", which applies to the unmarked wedding booking. Declan can add the connector through the listing's "Add to Claude" link.